Picking any Claude model for direct prompting is possible, since all models are available for it. Assuming identical zero data retention (ZDR) terms for whichever model gets picked would be a mistake, though. The ZDR status is "Eligible", but it names an exception: a group called Covered Models is under restrictions. This pairing of universal model availability with model-dependent ZDR eligibility describes the Messages API, whose endpoint is `/v1/messages`.